Lokalise, a localization platform that uses Claude, stated its next steps in its case study on claude.com. One was to use retrieval augmented generation (RAG) to tailor translations to individual customers' styles and context. Another was to use Claude to evaluate translation quality through the Multidimensional Quality Metrics (MQM) framework. The MQM evaluation was meant to help customers decide which translations need review and which are ready for immediate publication.